Some prompts ask for discovery and close reading at once, for instance finding recent quantum computing articles and analyzing the most relevant one in depth. The cited analysis that `claude-opus-5-6` returns for such a prompt comes last in a sequence: candidate articles are found by searching, the most promising are picked, and their full content is retrieved. On the Claude Messages API, the `web_search` tool supplies the candidates and the `web_fetch` tool, configured with `"citations": {"enabled": true}`, supplies the full content.